**Extended thinking is on, but Claude reasons once, then fires five tool calls in a row without pausing to think about any result. What am I missing?**

You need a beta. Extended thinking on the Claude API is the deprecated mode with thinking type `"enabled"` and a fixed `budget_tokens`. In that mode, Claude thinks between tool calls (called interleaving) only when the request sends `interleaved-thinking-2025-05-14`. Claude Opus 4.5 and Claude Haiku 4.5 both interleave once the beta is present.

The requirement belongs to extended thinking alone. On models that reject `"enabled"`, you use adaptive thinking, which interleaves with no beta, and sending the beta there does nothing. Claude Opus 4.6 also ignores it, because only adaptive thinking interleaves on that model.